A tutoring platform runs on Amazon Bedrock with Claude Opus 4.6, whose base model ID is `anthropic.claude-opus-4-6-v1`. To make upgrades easy, a developer wrote a configuration template that appends `-v1` to whichever model name is chosen, and he now plans to try Claude Opus 4.7 and Claude Sonnet 4.6.

That template will build the wrong strings. Claude Opus 4.6 is the last Bedrock model ID that carries `-v1`, and Anthropic dropped the suffix starting with Claude Sonnet 4.6. The correct base IDs are:

```text
anthropic.claude-opus-4-6-v1
anthropic.claude-sonnet-4-6
anthropic.claude-opus-4-7
```

The two 4.6 models differ from each other, so a rule based on the version number alone fails. Within the 4.6 generation and later, he should keep `-v1` for Claude Opus 4.6 only and leave it off the newer IDs.